Which members of a Java class end up as properties of the JSON that Claude returns? With structured outputs (schema-conforming JSON responses) in the Claude Java SDK, the answer comes down to the access modifier. A field or getter that other code can't reach publicly is left out of the generated JSON schema, while one declared `public` is included with no extra work. This is only the default rule. When it doesn't suit a class, for example because a non-`public` field belongs in the output or a `public` one doesn't, Jackson annotations change the selection.